Running Claude Code on Linux inside WSL does not meet the platform requirement for the built-in charts feature. The supported platforms are macOS and Linux outside WSL. A supported platform alone is not enough, because the feature also calls for a claude.ai subscription and a minimum version: v2.1.321, or v2.1.326 on Team and Enterprise. The feature is a mod, a plugin whose handlers Claude Code runs in its own process, and it is listed in `/plugin` as `cc-plugin-easel` when the session has it.